A community theater using a script-analysis app worries about a surprise bill and asks the developer to shut off access once it has used "enough." The developer considers watching the theater's token count in the Claude Console and disconnecting it at a threshold he picks.

Claude Platform OAuth linked billing (beta) puts that control with the customer. The theater pays for its requests through its linked Claude organization, and the theater's own spend caps are what limit its usage. The developer's reply should point the theater to those caps.

The figures on the User profiles page shouldn't be used to stop a customer at an amount the app owner chooses. They refresh about once an hour, a request can take a few hours to appear, and the page doesn't show what the customer paid or its rates.